**`RedactedThinking`, `ContainerUpload` and six more `BetaContentBlock` variants (C#, beta)**

`RedactedThinking` and `ContainerUpload` belong to a group of eight variants of `BetaContentBlock`, the 18-variant union for blocks in a beta Claude API response in the Anthropic C# SDK. The other six in the group are `Text`, `Thinking`, `ToolUse`, `ServerToolUse`, `Compaction` and `Fallback`. The ten variants outside the group are seven non-MCP tool results and three MCP variants. A `TryPick*` method narrows a block to any one of them, for example `TryPickCompaction` or `TryPickToolUse`.